**Is there a ready-made dev container for Claude Code, or do I write the firewall rules from scratch?**

There is a starting point. The claude-code repository publishes an example dev container, meaning a Docker container managed by VS Code or a compatible editor, and it ships with a default-deny iptables firewall.

Copy the example into your own repository, then adjust three things to suit your environment:

- the firewall allowlist
- the base image
- the pinned Claude Code version

Treat it as a template to adapt. Keep in mind when editing the allowlist that a session able to reach the network can leak data that Claude can read.